**claude.ai sync**, which brings skills enabled in your Claude account into Claude Code (v2.1.273 or later, same account), runs when a Claude Code session starts. After that, Claude Code checks for changes about every 10 minutes. The sync is one-way: it reads from your Claude account and never changes anything in it. API key sign-in and cloud providers such as Amazon Bedrock are excluded from syncing.